**`results.jsonl`: line count and write timing**

`results.jsonl` contains one JSON line per case per rep, a rep being one repeated run of an eval case. The `/claude-api hillclimb` workflow, which iterates on a Claude-powered app, keeps one such file in each variant directory (`baseline/`, `v1/` and so on). With ten cases and two reps, a complete file has twenty lines. Every line is appended the moment its case completes, so finished work survives a crash.